Solve Intelligence's customers reported improvements in quality as well as in efficiency, according to Anthropic's case study of the patent AI company. Drafting becomes a conversation with the company's assistant, in which Claude works. Customers reported better translations, fewer miscommunications and often stronger drafts, because the assistant works from a much richer body of context.